**Matching an MCP progress update to its request**

Progress updates in the Model Context Protocol (MCP), version 2026-07-28, arrive out of band, so each one needs a link to the request it describes. The link is a token: the initial request supplies it, and the `notifications/progress` notification repeats the same value. If the initial request gave the token `"oivaizmir"`, updates about that request carry `"oivaizmir"` too. The mandatory params field for this value is `progressToken`.

```json
{
  "jsonrpc": "2.0",
  "method": "notifications/progress",
  "params": {
    "progressToken": "oivaizmir",
    "progress": 50
  }
}
```